**Claude Code Monitoring template and OTel quickstart compared**

Anthropic points organizations running Claude Code on Google Cloud to two resources for working with Claude Code's OpenTelemetry (OTel) data. One is a finished dashboard, and the other is a starting point for custom telemetry.

| | Claude Code Monitoring template | Claude Code OTel quickstart |
|---|---|---|
| What it is | A ready-made Cloud Monitoring dashboard | A setup for custom Claude Code telemetry |
| Where data appears | One view in Google Cloud Monitoring | Google Cloud Observability suite (including Cloud Logging and Cloud Monitoring), plus BigQuery |
| What it covers | Adoption, coding activity, token usage, estimated spend | One partitioned table per event type, with SQL queries |

The template is built for following usage and costs by user and by model during a rollout. An administrator can copy it directly from inside the Cloud Monitoring console.

The quickstart configures Claude Code to export OTel data straight to Google Cloud's observability services. Its BigQuery tables hold five kinds of logged event: API requests, tool decisions, tool results, assistant responses and completed hook executions. The SQL it ships answers questions about spend per developer/model, how often tools succeed and how long they take, how long hooks cause waits, and what happens per turn and per session.

Anthropic also describes what a typical adoption view in Cloud Monitoring displays: active developers, the number of sessions over the last 24 hours, and total tokens consumed. The same view counts requests that were blocked when developers reached spend caps enforced by the Claude apps gateway, the self-hosted service between Claude Code and Claude on Google Cloud. Anthropic suggests connecting that count to an existing ticketing system, giving developers a way to request an increase.